`client.beta.messages.stream` is the call that the Claude Cookbook's agentic search loop makes in the Anthropic Python SDK (0.111.0 or later). It streams so that the client's read timeout applies per event rather than per response, then collects the result with `get_final_message()`. The request dictionary has eight fields, with `max_tokens` at 64,000; the uppercase names are constants defined earlier in the harness.

```python
request = {
    "model": MODEL,
    "max_tokens": 64_000,
    "tools": TOOLS,
    "betas": BETAS,
    "thinking": THINKING,
    "output_config": OUTPUT_CONFIG,
    "context_management": CONTEXT_MANAGEMENT,
    "messages": messages,
}
with client.beta.messages.stream(**request) as stream:
    response = stream.get_final_message()
```